`list_runs` and `get_run_log` are two actions of Claude Code's `RemoteTrigger` tool, which manages cloud scheduled tasks (Claude Code runs hosted in the cloud). `list_runs` returns a task's recent runs and requires `trigger_id`; `get_run_log` reads the log of a single run. The `session_id` field names the run to read, using a value from a `list_runs` result, and `cursor` pages through the results of either action. Both actions need Claude Code v2.1.227 or later and appear in the TypeScript Agent SDK's `RemoteTriggerInput` type.